# How to keep the prompt cache while async tools run

Prompt caching is supported with async tools on the Claude Messages API. An async call is a custom tool call that you first answer with a `tool_result` that has `status: "running"` and answer again later with a late result. These steps reduce cache loss.

**1. Declare the wait tool on the first request.** Claude calls the wait tool when it has nothing else to do until a result arrives. Adding it later changes `tools`, and that change invalidates the cache.

**2. Expect most late results to be harmless.** They're appended to the end of `messages`, so cached content usually stays the same. There are exceptions:

- After an empty response, or one that you left out of `messages`, invalidation can start at the previous result.
- Right after a response that ends at a `compaction` block, invalidation can start at the call's latest result before that block.

**3. Refresh the cache during long waits.** No request is open while your application holds the wait call, and a wait longer than the cache's lifetime loses the cache. Before it expires, take the request that Claude answered with the wait call and send it again with `max_tokens: 0`. Some requests can't use `max_tokens: 0`, so confirm that yours can before relying on this.

**4. Batch your tool result clearing.** The context editing strategy `clear_tool_uses_20250919` never removes an async call or its results, even once the call has ended. Those results can hold the prompt above an `input_tokens` trigger, which is the default trigger type. In that state, each new ordinary tool result can cause an older one to be cleared, and every clearing invalidates the cache. Set `clear_at_least` so that clearing happens in larger batches.